A cache write charge applies to a Claude pre-warm request, the `max_tokens: 0` Messages API call that loads a prefix into the prompt cache, whenever that prefix is not already cached. This is the same treatment that any other request gets. Zero output tokens are billed. To confirm that a write occurred, look at `usage.cache_creation_input_tokens`, shown here in an excerpt of a response's `usage` block:

```json
"input_tokens": 8,
"cache_creation_input_tokens": 5120,
"cache_read_input_tokens": 0,
"output_tokens": 0
```